To compare staging and production MCP servers side by side, Elena opens two terminals and starts signing in from both. The second attempt fails with `EADDRINUSE`.

In the MCP Inspector TUI, the Inspector's terminal interface, the OAuth callback listener defaults to port 6276. Only one TUI OAuth flow can hold that port at a time, so a second concurrent flow fails. She overrides the address by passing `--callback-url` or setting `MCP_OAUTH_CALLBACK_URL`.

One option is a different fixed port per instance, with each redirect URI matching exactly what is registered:

```bash
mcp-inspector --tui --catalog mcp.json --callback-url http://127.0.0.1:6280/oauth/callback
```

The other option applies when the authorization server registers redirect URIs dynamically. Port `0` then requests an ephemeral port assigned by the operating system:

```bash
mcp-inspector --tui --catalog mcp.json --callback-url http://127.0.0.1:0/oauth/callback
```